An application can be checked against local code, a decision drafted, and each step logged for audit by software, while a human reviewer still sees the result before the applicant does. Anthropic presents that workflow as an example of agentic features added to existing government software. The features are built on Claude, and the use case appears on Anthropic's Claude for government page.